**How to allow an internal Git host in self-hosted Claude Managed Agents**

Sessions on a self-hosted Claude Managed Agents server can clone from and push to only those Git hosts that you have allowed. A host inside your own network may need extra steps beyond listing its name. The hostname `git.example.com` below stands for your host.

1. Open the server's settings file. Put the host under `git.allowed_hostnames` and the branches agents may push to under `git.allowed_push_refs`.

   ```yaml
   git:
     allowed_hostnames:
       - git.example.com
     allowed_push_refs:
       - refs/heads/agent/
   ```

2. Check what the hostname resolves to. When it resolves to a private address, the next move depends on who controls its DNS records.
   - If you control them, add the hostname to `git.private_hostnames` as well, with no port.
   - If another party controls them, use the host's IP address in place of the name, both in `git.allowed_hostnames` and in repository URLs.

3. Look at the host's certificate. A host that uses a private certificate authority requires you to trust that authority.

4. Apply the settings change.

Confirm the network path too. The server connects straight to the Git host, and `HTTPS_PROXY` is not used for Git traffic, so the network must allow that connection.

With the host allowed, attach a repository while creating a session. Add a `github_repository` resource containing the repository's HTTPS URL and an access token. That resource type is the right one for an internal host that is not GitHub, since it is used for any Git host. The requests you would use to access GitHub repositories, token rotation included, work on your self-hosted server.